A vice president on a deal team objects to a slide that summarizes five growth forecasts running from 10.6% to 22.7% a year. The spread looks too wide to be useful, and she asks how a tighter figure could be justified.

The pitch-deck skill in Anthropic's Pitch Agent plugin (repository anthropics/financial-services) answers this in `calculation-standards.md`. For a consensus on CAGR, the compound annual growth rate, the method excludes the highest and lowest estimates as outliers and uses the range of the central cluster that remains:

```
Sources: 10.6%, 16.4%, 17.2%, 19.0%, 22.7%
Exclude outliers: 10.6% (low), 22.7% (high)
Central cluster: 16.4%, 17.2%, 19.0%
Consensus: 16-19% or 16-17% (conservative)
```

The team can therefore show 16-19%, or 16-17% as the conservative version. This differs from the file's market-size consensus, which keeps the full range of all estimates.